`--workspace-id` is a flag of `ant auth login`, the sign-in command of Claude's `ant` CLI. It selects a workspace directly and skips the workspace picker in the browser. Without the flag, the first sign-in under a profile (the name under which the CLI stores a sign-in) asks you to pick a workspace, preceded by an organization choice if you belong to more than one Claude Console organization. The issued token is scoped to the selected workspace, which limits the CLI to that workspace's resources.

```bash
ant auth login --workspace-id wrkspc_01...
```